Making what gets built match what the team agreed is the stated purpose of having engineers build from the current spec. Engineers working in Claude Code can do so when their team writes its specs in Productboard and Claude is connected to that platform. The Claude marketplace listing that makes this claim is the one for the Productboard connector.